**Choosing latency settings without testing everything**

A team speeding up a Claude API agent rarely has the budget to try all settings together. A cheaper route is triage: keep what harms neither cost nor accuracy, drop what doesn't suit the product, and shortlist the rest for a run of all its combinations. The winner per product is the quickest setting that still meets the quality bar. In the worked example, a phone line was measured by p90 TTFT (time to first token) and a chat agent by p50 TTLT (time to last token). The method comes from Latency Optimization, a Claude Cookbook guide published November 2, 2026.